**Our ops lead wants a person to see every shell command before it runs, but doesn't care about file reads. How do I express that in Claude Managed Agents?**

Set a toolset-wide default and override it for `bash` alone. In `agent_toolset_20260401`, `default_config` applies to all built-in tools, and an entry in `configs` replaces the setting for the tool it names.

```json
{
  "type": "agent_toolset_20260401",
  "default_config": {
    "enabled": true,
    "permission_policy": { "type": "auto" }
  },
  "configs": [
    { "name": "bash", "permission_policy": { "type": "always_ask" } },
    { "name": "web_fetch", "enabled": false },
    { "name": "web_search", "enabled": false }
  ]
}
```

Every `bash` call now pauses until you send a `user.tool_confirmation`. The file tools stay on `auto`, where the server evaluates each call and may still deny one or pause on it. The two web entries follow the recommended starting point of keeping those tools off.